**Q: Where do the plan comparison table and the portal's plan mix come from in commerce-agents telecom? I'm trying to find the files.**

A: Two files in the telecom example's `api/` folder of Anthropic's anthropics/commerce-agents repository register them. On the storefront, `api/plan_matrix.py` registers `present_plan_comparison`. Every cell of that comparison is filled from products the session has seen, plus the subscriber's plan and usage. On the merchant portal, `api/plan_mix.py` registers `present_plan_mix`, and it draws on `plan_mix_rows`. So `plan_matrix.py` serves shoppers comparing ACME Mobile plans, while `plan_mix.py` serves the merchant side.